**Where the organization runs decides how usage history is read**

Historical API usage and cost can be viewed in the Claude Console on two pages: Usage, at `platform.claude.com/spending/api-usage`, and Cost, at `platform.claude.com/spending/cost`. The legacy Usage and Cost API is a programmatic route to similar data at a granular level, with one endpoint for usage and one for cost. How much of that route is open depends on the platform.

For a Claude Console organization, both endpoints are supported and take Admin API credentials.

Claude Platform on AWS has a short rule. Reporting there uses the Usage and Cost Analytics API, currently in beta, in place of the Usage and Cost API.

Claude Models on Google Cloud (Anthropic managed) sits between the two. Half of the legacy API is present: the usage endpoint can be called, and the cost endpoint isn't available. The usage call differs from a Console call in three respects.

- It's sent through the organization-level base URL.
- It authenticates with Google Cloud credentials instead of an Admin API key.
- It's allowed by just one predefined IAM role, `roles/claude.admin`.

An analyst on that Google Cloud offering who needs spending figures has two places to get them: the Usage and Cost Analytics API, or the **Cost** page in the Claude Console. A colleague holding a different predefined IAM role would not be permitted to make the legacy usage call, because `roles/claude.admin` is the only predefined role that allows it.